Building the Zoom plugin's Qt sample for the Zoom Video SDK on Linux takes CMake version 3.14 at minimum, with the language level fixed by `set(CMAKE_CXX_STANDARD 17)`. Two dependencies are looked up as required packages. For the GUI, the build calls `find_package(Qt6 COMPONENTS Core Widgets REQUIRED)`, and `find_package(Qt5 COMPONENTS Core Widgets REQUIRED)` is offered as the alternative. Audio support comes from `find_package(ALSA REQUIRED)`. These settings belong to the project named `VideoSDKQtDemo`, shown in the plugin's SDK Wrappers and GUI Integration guide.